A junior developer at a hotel chain has sent a guest review to Claude with a scoring tool attached, and the request succeeded. He is now staring at the response object, unsure where the numbers are. With tool use in the Anthropic Python SDK, the structured JSON sits in the `input` of a content block whose `type` is `"tool_use"` and whose `name` matches the tool he defined.

The Claude Cookbook recipe on extracting structured JSON (April 3, 2024) reads it with a short loop. The result variable starts at `None`, so a response with no matching tool call reaches a fallback message.

```python
json_sentiment = None
for content in response.content:
    if content.type == "tool_use" and content.name == "print_sentiment_scores":
        json_sentiment = content.input
        break

if json_sentiment:
    print(json.dumps(json_sentiment, indent=2))
else:
    print("No sentiment analysis found in the response.")
```

Here `response` comes from `client.messages.create`, and `json` is imported. For another tool, he swaps in that tool's name.